**Q: I'm building a small HTTP wrapper by hand. Besides authentication, which headers does the Claude API's user profile listing call take?**

The beta List User Profiles endpoint, `GET /v1/user_profiles`, accepts three headers, and each is optional. `anthropic-version` is a string, such as `2026-10-21`. `anthropic-beta` is an array of `AnthropicBeta` values. `anthropic-workspace-id` is a string; the Claude Platform on AWS form of the request sends it as `anthropic-workspace-id: $ANTHROPIC_AWS_WORKSPACE_ID`.

Pay attention to the beta value if you filter by status. The `enforcement_status[]` query parameter is rejected with `invalid_request_error` under the `user-profiles-2026-09-04` and earlier beta headers.